**Tracing who can reach one of our repos through Claude Tag. I looped over the Bundle's targets in Python. Done?**

```python
client = anthropic.Anthropic()

targets = client.beta.organization.claude_tag.bundles.targets.list(
    "capp_011CZkZjLP1cWxj5EtMmdgbq"
)

for target in targets:
    print(f"{target.id}: {target.type}")
```

Not yet. A Bundle is a named set of access, such as connectors and repositories, and its targets in the Claude Tag API cover attachments to channels and workspaces only. If the Bundle is attached to anything else, this loop won't print it. Two examples are your Slack defaults (the organization-wide values set in claude.ai) and a rule that covers many channels. Look for those attachments in claude.ai. The API is in beta and available to Claude Enterprise organizations only.